**Q: I assumed plugin-dev's sample `test-generator` agent only sketches happy-path test ideas and leaves the real files to me. Is that right?**

No. In the AI-Assisted Agent Generation Template of the plugin-dev plugin for Claude Code (anthropics/claude-plugins-official), the sample `test-generator` system prompt tells the agent to generate test cases covering both happy paths and edge cases. Its other listed responsibilities are to analyze code to understand behavior, follow project testing conventions and ensure high code coverage. The output format asks for complete test files with four things: test suite structure, setup/teardown if needed, descriptive test names and comprehensive assertions. Setup and teardown are the conditional item, included only when the tests need them.